The logs of a crossword-construction service show the same HTTP 400 again and again, because its wrapper retries every failed call to Claude Managed Agents. The failures started when the team swapped in a different model ID but kept the rest of the `model` object, which looked like this before the swap:

```json
{"id": "claude-opus-5-6", "effort": "high", "inference_geo": "us"}
```

Two settings in that object produce a 400 when the model can't honor them. One is an `effort` level in a per-session `model` override that the model doesn't support. The other is `inference_geo`, the pin on which geography serves model requests, set on a model without geographic inference pinning.

The developer should change the object instead of resending it. Omitting `effort` from the override runs the model's default level, and omitting `inference_geo` clears the pin for that session.